**How do I pass API keys into the sandbox so the model's script can authenticate with my MCP servers?**

You don't. In MCP programmatic tool calling (code mode), API keys, authorization tokens and other credentials stay with the host and are never exposed to the generated code. The script only calls typed functions that the host generated from the tool schemas:

```typescript
await ticketing_createIssue({
  title: "Error: connection timeout",
  priority: "high",
});
```

No key appears in that call. The host intercepts it and adds the authentication when it forwards the call to the MCP server, then returns the result to the sandbox.